In his first week, a new hire in accounting wanted one small answer: how much vacation the company offers. He started Claude's Research feature, which runs deep, multi-step searches across the web and internal data, takes longer, and may use more messages. It was more than the question needed.

Everyday questions like his suit enterprise search, the "Ask Your Org" project available on Claude Team and Enterprise plans. Compared with Research, it is optimized for quick knowledge retrieval: it searches the internal sources he has connected and responds faster when the goal is a specific piece of information. Once an Owner has completed setup, he clicks the "Ask {org name}" project in the sidebar, authenticates with the services he wants searched, and asks, "What is our vacation policy?" Claude answers with source citations.